As a security signal, `idp_hint=claude` has no value. In sign-up with Claude from a connector (beta), Claude adds this query parameter to its authorization request after the person picks **Continue with Claude**, yet any party can put the same text in a URL. It confirms neither who the person is nor which OAuth client is calling. A connector's authorization server therefore shows its permission screen every time, so the person can check which client is asking for access and spot one that isn't Claude.